**Which Anthropic endpoint generates embeddings? I've been using the Claude API for a while and figured it would be included.**

Anthropic doesn't currently provide embedding generation, so you'll need a different provider for that part. The Claude Academy course "Building with the Claude API" recommends VoyageAI.

An embedding is a list of numbers representing the meaning of some text, and it's what semantic search relies on to find relevant chunks in a RAG (retrieval-augmented generation) pipeline. Because VoyageAI is separate from Anthropic, you sign up for a VoyageAI account and get a VoyageAI API key, which is free to get started. From Python, you can then generate embeddings with the `voyageai` library.